A freelance web developer named Tunde hasn't updated the Claude Desktop app in a long while. He asks Claude in the Code tab to make the app dark brown in dark mode, approves the files, and sees no change.

What Claude wrote for him is a Claude Code mod, a plugin that can set the Code tab's colors. Mod colors require Claude Code v2.1.324 or later in the Code tab, so an old version is a likely cause. The fix has three steps: update the Desktop app, restart it, and start a new local session in the Code tab. Because Claude wrote this mod, Tunde also asks for it again in that new session.

This check doesn't apply with a third-party provider instead of a Claude account in Claude Desktop v5.11492.5 or earlier, where the Code tab keeps its own colors.